Tunde joined a logistics company and inherited a route-planning repository that he had never seen. He planned to spend his first afternoon typing a long description of the folders, libraries and build commands so that Claude Code would understand the project.

He doesn't have to write that summary by hand. The `/init` command is the first step when starting with a new project in Claude Code. In the Claude Code terminal he types:

```
/init
```

Claude Code then scans the codebase and takes note of the project structure, the dependencies, the commands and the coding patterns. It summarizes what it finds in a file named CLAUDE.md, which Claude reads automatically in future conversations. Tunde ends up with a written overview drawn from the repository itself, and his later sessions on the route planner begin with that knowledge already loaded.